**Should `str_replace` in Claude's text editor tool replace every match?**

*I implemented it as a replace-all, like find-and-replace in my editor. A colleague says that's wrong for the Claude API.*

Your colleague is right. In `text_editor_20250728`, the `str_replace` command takes `path`, `old_str` and `new_str`, and it replaces exactly one occurrence. Your handler must return an error when `old_str` matches zero times or more than once. In Python, given the file's text:

```python
def str_replace(text, old_str, new_str):
    count = text.count(old_str)
    if count != 1:
        raise ValueError(f"expected 1 match, found {count}")
    return text.replace(old_str, new_str)
```

Catch that exception and send its message back in a `tool_result` with `"is_error": true`, so that Claude can recover.